**Q: What values does claude-code-security-review hand back after it runs? I want to know how many issues it found and where the details are.**

The claude-code-security-review GitHub Action defines two outputs, and they match your two questions. `findings-count` is the total number of security findings. `results-file` is the path to the results file, which is in JSON format.

Note that `results-file` holds a path rather than the results themselves, so you read the JSON file at that location to get the details. Those two are the only action outputs the README lists. Separately, the `upload-results` input, which defaults to `true`, controls whether results are uploaded as artifacts.